**Glossary: five terms for working with the Claude memory tool**

These terms describe the memory tool, an Anthropic-provided tool on the Claude API for Claude 4 and later models that stores information in files across conversations.

**Memory directory.** The collection of files that Claude addresses under `/memories`. With the tool enabled, a model such as `claude-opus-5-6` checks this directory automatically before it begins a task, saves what it learns there while working, and reads those files in later conversations to resume earlier work.

**Just-in-time context retrieval.** The pattern of fetching information at the moment it is needed. An agent writes findings to memory files and reads them back on demand instead of loading everything relevant at the start. The active context stays focused on the present task, which matters in long-running sessions that would otherwise overwhelm the context window.

**Handler.** The application code that executes memory operations. It treats `/memories` as a prefix and maps it onto real storage, such as keys in a database or one directory per user.

**`tool_use` and `tool_result`.** The pair of blocks that carry one operation. Claude's `tool_use` block states the request and has an `id`. The application runs the request against storage it controls and replies with a `tool_result` block whose `tool_use_id` holds that same value.

**Path traversal protection.** The security rule that the handler restricts all memory operations to the `/memories` directory, so that a requested path cannot reach anything outside it.